An organization with HIPAA compliance enabled can choose to use Claude's scientific research tools even though its Business Associate Agreement (BAA) doesn't cover them. The organization carries the risk, the tools must be available to it, and protected health information has to stay out. Once the earlier steps are done, starting with the unified HIPAA configuration, an Owner finishes by opening **Organization settings > Claude Science**, selecting **Set up**, accepting a notice and picking who gets access to Claude Science (beta).